`repo:<owner>/<repo>:environment:agents-prod` is the `sub` claim of the identity token issued to a GitHub Actions job that declares the environment below. For `ant apply`, the `ant` CLI command that manages Claude API resources as files, the Workload Identity Federation rule's `subject_prefix` must match that string.

```yaml
jobs:
  apply:
    environment: agents-prod
```

Enable the rule for one workspace only, the one recorded in the lockfile `claude-lock.json`; the token exchange then needs no workspace ID. In GitHub, protect `agents-prod` with required reviewers and restrict it to `main`.